A robotics hobbyist named Dmitri streams video from a workshop camera and wants his Windows viewer to run its own code on every incoming frame, and to react when the feed starts or stops. He can't see where those frames would enter his program.

They enter through a class he writes himself. In the Zoom Video SDK for Windows, an app receives raw YUV frames by implementing `IZoomVideoSDKRawDataPipeDelegate`. The Zoom plugin's Windows API reference (partner-built, in anthropics/knowledge-work-plugins) shows two overrides: `onRawDataFrameReceived(YUVRawDataI420* data)`, where each frame is processed, and `onRawDataStatusChanged(RawDataStatus status)`, where on/off changes are handled.

```cpp
class MyVideoRenderer : public IZoomVideoSDKRawDataPipeDelegate {
    void onRawDataFrameReceived(YUVRawDataI420* data) override {
        // Process frame
    }
    void onRawDataStatusChanged(RawDataStatus status) override {
        // Handle on/off
    }
};
```

Dmitri passes an instance as the delegate to the raw data pipe's `subscribe(resolution, delegate)`.